**Q: The "What drives it" bullets in a Clinical Trial Forecast summary are meant to be quick one-line fragments, correct?**

That belief is mistaken. The style guide for Anthropic's Clinical Trial Forecast skill asks for 2–4 full sentences in each "What drives it" bullet of the report's Summary. Each bullet covers what the quantity is, what evidence pins it (named trials with their numbers), and what it does to the answer, given as a range. The guide forbids compressed clauses, parenthetical number stacks and " — " chains in these bullets. It adds a limit on the condensing step: condensing must not buy length by turning sentences into fragments.